The `recommendation` field on the claude-for-manufacturing intake form advises on whether to bid, and the intake form contract says how the `quote-build` skill responds to it. A value of `no_bid` does not block quoting, since it is a recommendation and not a decision; `quote-build` proceeds if the estimator says to. A value of `partial` sends `quote-build` to each line's `line_recommendation`, and it then quotes the lines whose decision is not `declined`.